A museum's IT administrator moves a Rust chatbot onto a new machine. He types a question about exhibit loans and gets the error "ANTHROPIC_API_KEY is not set". He didn't write the program and wants to know where it looks for credentials.

The chatbot follows the Rust client in the Model Context Protocol "Build an MCP client" tutorial (docs version 2026-07-28). Its `request_model` helper, which sends the conversation to Claude, reads the key from an environment variable on each call:

```rust
let api_key = std::env::var("ANTHROPIC_API_KEY").context("ANTHROPIC_API_KEY is not set")?;
```

If the variable is missing, the call fails with that message. The fix is to make `ANTHROPIC_API_KEY` available in the program's environment, and to keep the key secure. With the key present, the helper posts the request to `{base_url}/v1/messages` and sends the key in the `x-api-key` header.